# Reference table: what each failure does to a scheduled deployment

When something goes wrong for a scheduled deployment in Claude Managed Agents (beta), two questions matter: does a deployment run (the record of a trigger attempt) get written, and what state is the deployment left in?

| Situation | Run recorded | Effect on the deployment |
| --- | --- | --- |
| Session creation is rate-limited | `session_rate_limited_error`, immediately, with no retry | Tries again at the next scheduled occurrence |
| Agent is archived | None | Archived by the same operation |
| Agent is deleted | None | Archived when the next scheduled trigger finds the agent missing |
| Agent references an archived subagent | `agent_archived_error` | Paused |
| Another unrecoverable session-creation error, such as an archived environment or vault | Failed run | Paused |
| Agent version, its advisor, or an agent it lists uses a retired model | `unknown_error` at the next scheduled trigger | Paused |
| Retired model on Claude Platform on AWS | `session_creation_rejected_error` at every scheduled trigger | Stays active |
| Async tools are enabled and the session can't use them | `session_creation_rejected_error` | Not paused |

Some rows need extra detail.

The rate-limit row concerns creating the session. Limits on the underlying API calls within a session are handled by that session.

When an unrecoverable error pauses a deployment, `paused_reason.error.type` on the deployment repeats the failed run's `error.type`, so the cause can be read from either object.

On Claude Platform on AWS, the retired-model failures continue until the agent is updated and the deployment is moved to the agent's latest version.

For repeated async-tool failures, the remedy is to update the deployment and turn async tools off by setting `async_tools` to `{"type": "disabled"}`.